**When a video subscription fails on Windows**

A failing video subscribe is one of the problems that the Zoom plugin's `video-sdk/windows` skill lists for developers using the Zoom Video SDK for Windows, alongside callbacks not firing and build errors. For this symptom the skill sends the developer to its Video Rendering guide and names the place in the code where the subscription belongs. The application should make the subscription inside the callback `onUserVideoStatusChanged`.